Account data and preserved records are two categories that customer-managed encryption keys (CMEK) on Claude Platform don't cover. Account data for users in the organization includes names, email addresses, and profile pictures. Preserved records are specific records that Anthropic can preserve in three narrow cases. Both categories are encrypted with Anthropic's key.